**Questions and answers: telemetry, logs, and account data under CMEK on Claude Platform**

Customer-managed encryption keys (CMEK) encrypt stored Claude Platform data with a key the customer supplies. Operational and account data is mostly outside that scope.

*Does my key encrypt audit logs?* No. Audit logs, the Activity Feed, and telemetry network traffic such as OpenTelemetry stay under Anthropic's key, so that you can maintain compliance even if your key can't be used.

*What about my OpenTelemetry destination configuration?* Anthropic's key encrypts those settings, which include the destination's name, its endpoint URLs, and its request headers. You can write header values, but API responses never return them.

*Is Claude Code telemetry covered?* When Claude Code connects through an LLM gateway or proxy, meaning a custom `ANTHROPIC_BASE_URL`, CMEK does not apply to its operational telemetry. To turn that telemetry off, set the `DISABLE_TELEMETRY` environment variable to `1`:

```bash
export DISABLE_TELEMETRY=1
```

*Are my colleagues' names and email addresses under my key?* Account data for users in your organization is encrypted with Anthropic's key. It includes names, email addresses, and profile pictures.

*Can Anthropic keep records under its own key?* Anthropic can preserve specific records in three narrow cases, and those preserved records are encrypted with Anthropic's key.

*Do these features stop working with CMEK?* The features that store data under Anthropic's key remain available. Some can be turned off in **Settings**.